A client that receives an HTTP 400 from the Claude API's List Effective Spend Limits call, `GET /v1/organizations/spend_limits/effective`, can check whether the failure is `organization_type_not_supported` by reading the response body. The code sits inside the `error` object, under `details`, so the full path to inspect is `error.details.error_code`. This call is available to Claude Enterprise organizations only; Claude Console organizations are excluded.